**How do I find out who has access to a given Claude project through the Compliance API?**

The Claude Compliance API has an endpoint for this, called "List project collaborators". Send a GET request with the project's ID in the path:

```
GET /v1/compliance/apps/projects/{project_id}/collaborators
```

Replace `{project_id}` with the ID of the project you want to inspect. The endpoint lists three kinds of access on that project: users, groups, and organization-wide grants. The result therefore covers more than individual people. A project that has a group or an organization-wide grant on it shows those entries as well, alongside any users.